**Why don't my Zoom Windows SDK callbacks run on their own? I registered a listener and assumed the SDK would just call it.**

The SDK doesn't call your listener directly when a result arrives. According to the Windows message loop troubleshooting guide in the Zoom plugin's Meeting SDK skill (a partner-built plugin in Anthropic's knowledge-work-plugins repository), the Zoom Windows SDK dispatches its callbacks through the Windows message pump, meaning the loop in which an application retrieves messages from its queue and dispatches them. If your application never processes Windows messages, the SDK's callbacks are queued and are never delivered. Registering a listener is not enough; your code also has to be pumping messages with `GetMessage()` or `PeekMessage()`.